**Questions and answers on the working rules of `rfq-to-quote`**

The `rfq-to-quote` skill in the Claude for Manufacturing plugin chains three member skills, `customer-inquiry-intake`, `data-consolidate` and `quote-build`, to take an RFQ (request for quote) to a drafted quote.

*What does the skill tell Claude to do before anything else?*
Find the plant setup. From the task's own folder, and never by using `cd` into the plugin, Claude is to run:

```
python3 -I <this skill's folder>/../../shared/scripts/plant_setup.py find
```

Next comes the `setup_page_first` step, followed by reading the profile at `profile_path` and any rate at `rates_path`.

*May Claude run a member skill's step from memory?*
No. The instruction is to load that member's SKILL.md ahead of the step. Pricing from memory, the skill warns, drops exactly the rules that make a price defensible: the hours ladder, the default variance threshold and the outbound check.

*How is the internal estimating model built at step 7, the design step?*
It depends on the line's geometry path. Path C2 builds from the drawing. Path B works from a prior part's model and saves it as new. Path A uses text specs and yields a ROM (rough order of magnitude estimate) only. Path C1 starts from a STEP file, which is treated as unverified.

*What safeguards apply to the CAD work?*
An integrity check runs before and after every CAD step, and on path B the prior model is never overwritten.

*Does the chain halt when Autodesk Fusion is missing?*
It does not stop at step 7. The skill falls back to hand-entered features or to no design step, and labels the result accordingly. The skill as a whole requires no connectors and runs on a pasted RFQ and file exports, with each missing piece labelled.